Lucía, a product analyst, finds an entry called `brand-voice@synced` among her Claude Code plugins. She never added a marketplace for it and can't find any record of installing it, so she wonders where it came from.

It came from her claude.ai account. A plugin she turns on there also loads in Claude Code, alongside the plugins she installs from marketplaces, and that includes plugins her organization turns on for its members. Each one loads as `<name>@synced`, with no marketplace and no install record.

Synced plugins load in Cowork sessions, cloud sessions, and terminal sessions where she signs in with her claude.ai account. Terminal syncing requires Claude Code v2.1.273 or later. To turn this one off, Lucía can set `"brand-voice@synced": false` in a settings file, although disabling has no effect if her organization marks the plugin as required.